To kick off a Claude Code task or check on its progress with no computer at hand, open the Claude app on a phone. The app is offered on both Android and iOS. Two kinds of session can be reached this way: cloud sessions directly, and sessions running locally on your machine by way of Remote Control.